"create_project", "get_channel_info" and "search_users" share two traits: each states an action clearly, and each joins lowercase words with underscores. These are the sample names for tools on a Python MCP (Model Context Protocol) server given by Anthropic's mcp-builder skill. Its Python guide, in the anthropics/skills repository, recommends exactly this style, meaning clear, action-oriented tool names written in snake_case.